**Applet tools and execution tools in IFTTT for Claude**

The IFTTT integration for Claude includes four tools for working with Applets, the IFTTT items that its Claude marketplace listing says Claude can create or update for a user. It also includes two execution tools.

```
search_applets
get_applet
create_applet
enable_applet

run_action
run_query
```

The first group holds the Applet tools, and the second holds the pair used for execution.